A grant writer at a small museum hands Claude a complicated funding application and asks it to help work through the fields. Claude first needs to know which fields exist and where they sit. In the AI-assisted approach of `/pdf-viewer:fill-form`, a command in the PDF Viewer plugin from Anthropic's knowledge-work-plugins repository, the first step is a call to `display_pdf` without the elicit option. That option, `elicit_form_inputs: true`, would have the server prompt the user for values before the viewer opens, and it belongs to the user-driven approach.

Claude then inspects the returned `formFields`, which give four details for each field: its name, its type, its page and its bounding box, the rectangle it occupies on the page. This approach is intended for complex forms, unnamed fields, or cases where Claude has context for the values.